**Minimum arguments for the `anthropic_beta_memory` data source?**

Just one argument is required in the schema: `memory_store_id`, a String. It is the ID of the memory store that holds the memory, and it has the form `memstore_...`. A memory, in the Anthropic Terraform provider (`anthropics/anthropic`, public beta), is a text document at a path inside such a store.

The four remaining arguments are optional: `memory_id`, `find_one_by`, `view` and `betas`. This example sets the required store ID together with the optional ID of the memory to retrieve:

```hcl
data "anthropic_beta_memory" "example" {
  memory_store_id = "memstore_..."
  memory_id       = "mem_..."
}
```